A CAD plugin vendor lets Claude test its desktop installer. One exception in a click handler currently kills the whole run, and the developer wants failures contained and reported back.

For the Claude API's computer use tool (`computer_toolset_20260801`), the Python pattern keeps a `failed` flag while looping over the response. Before any failure, each handler call runs inside `try`. Afterward, the remaining calls are answered without being run.

```python
NOT_EXECUTED = "Not executed: an earlier computer action in this turn failed."

tool_results = []
failed = False
for block in response.content:
    if block.type != "tool_use" or block.toolset_name != "computer":
        continue
    result = {
        "type": "tool_result",
        "tool_use_id": block.id,
        "toolset_name": "computer",
    }
    if failed:
        result["content"] = NOT_EXECUTED
        result["is_error"] = True
    else:
        try:
            result["content"] = handle_computer_action(block.name, block.input)
        except Exception as err:
            result["content"] = f"Error: {err}"
            result["is_error"] = True
            failed = True
    tool_results.append(result)
```

`handle_computer_action` is the vendor's own function that performs the action. Skipping is correct because Claude planned later actions assuming that earlier ones succeeded.